# Runbook: releasing organization design systems through the Enterprise Admin Console

This runbook is for admins of Claude Desktop on third-party (3P) who keep a design system, a folder of brand files for Claude's designs and slides, as a plugin in a Git marketplace.

## First release

1. Open **Organization settings > Desktop 3P > Plugins** and add the marketplace. Put the commit in **Ref**. It has to be the full 40-character commit; branches and tags don't qualify.
2. Open **Organization settings > Desktop 3P > Capabilities** and enter the plugins in the **Design systems** row, for example `acme-design-system@acme-brands`.
3. Click **Save changes**.
4. Tell users to restart Claude Desktop, since they see a changed list of design systems once they restart.

## Later releases

An organization's design system is updated by publishing a new version and changing the commit in your settings. The version is in the plugin's `.claude-plugin/plugin.json`:

```json
{
  "name": "acme-design-system",
  "displayName": "Acme Design System",
  "version": "1.0.0",
  "description": "The Acme brand."
}
```

1. Edit the design system's files.
2. Raise `version`. Do this for every change to the files.
3. Confirm that `name` still matches the plugin's name in marketplace.json.
4. To change the title that users see, edit `displayName`. If the field is absent, users see the plugin's name.
5. Publish the change, enter the new full commit in **Ref**, and click **Save changes**.

If a release also changes the entries in the **Design systems** row, include the restart in your announcement.